**Advance notice of certificate expiry and clearer upstream failures**

An administrator who needs to know why an upstream's connection or cloud credentials failed could, as of October 5, 2026, read the underlying cause at the end of the logged warning. The same release, Claude Code 2.1.290, added a logged warning for the final 30 days before the certificate presented to the identity provider expires. Both messages appear in the log of the Claude apps gateway.